**Postmortem (illustrative): agent sessions failed after a retention setting changed**

**Summary.** A team used Claude Platform directly, with a workspace on Anthropic-managed storage. An Organization Admin used Enterprise Data Controls (in beta on Claude Platform) to turn off Anthropic Human Review, the step in which approved Anthropic reviewers can examine what automated safety monitoring finds. Three features in the workspace then stopped.

**Timeline.**

- 09:00: The admin changed the setting on the Data retention page (platform.claude.com/data-controls/retention).
- 09:10: A smoke test passed. That result proved little, because a change on this page can take up to 2 hours to apply.
- 10:40: Creating Claude Managed Agents sessions, and sending messages to existing ones, returned a 400 error with the code `workspace_human_review_disabled`.
- 10:55: The team found that Claude Managed Agents dreams had stopped and that App Attest no longer worked.

**Cause.** All three effects follow from the setting. App Attest doesn't work in a workspace with review off, and dreams run in no such workspace. Sessions, whether new or already created, can stop too. Here they did, because one requirement for running sessions with review off is that the workspace uses Enterprise Frontier Safeguards for the organization itself, and this workspace didn't.

**Detection gap.** The alert matched only the 400 error. That error is the usual symptom, but in some workspaces the request is accepted and the session fails later, when it runs. Monitoring now tracks session outcomes as well.

**Resolution.** The agent and App Attest workloads moved to a workspace with Anthropic Human Review on, which avoids these limits. The admin also checked the workspace policy on the Data retention page, since that policy enforces review settings for the organization's new workspaces.